**Q: Max effort, zero thinking. Possible on Claude Opus 5 or Claude Haiku 5.5?**

Neither model takes that combination. Claude Opus 5 and Claude Haiku 5.5 accept `thinking: {type: "disabled"}` only with `effort` at `high` or below, and the Claude API returns a 400 at `xhigh` or `max`. This is the highest effort that works with thinking disabled:

```json
{
  "thinking": {"type": "disabled"},
  "output_config": {"effort": "high"}
}
```

Removing the `thinking` param is not a loophole on Claude Opus 5. Thinking is on by default for that model, so a request without the param runs adaptive thinking rather than none.